**Q: I built my eval runner to never crash: any API error gets retried, then scored 0. That's the robust design, right?**

Not for config errors. Suppose a hill-climbing round (one change to your Claude app, followed by a rerun of the fixed eval) alters a model parameter, a tool config or `effort`, and the server rejects the setting. Your runner would turn that rejection into retries or scored zeros and march through the whole set anyway, which is the expensive failure: you pay for a full pass that never tested the change. The cheap outcome is a loud validation error on a single probe case. So run one case before the pass whenever a round touches a server-validated setting, and let a config error surface there instead of degrading it.